**How the Fingerprint connector for Claude handles queries**

The Fingerprint connector for Claude lets a user ask about Fingerprint's device intelligence data conversationally. Fingerprint's marketplace listing says that no dashboards or manual correlation are required. It also describes how a request is handled: Claude queries the user's Fingerprint workspace and returns insights in seconds. Both the response time and the removal of manual work are Fingerprint's own claims.